**Q: I've just inherited a big Excel financial model from a colleague who moved teams, and I don't trust it yet. If I run `debug-model` from the financial-analysis plugin in Anthropic's financial-services repo, what kinds of problems is Claude told to look for?**

The `debug-model` command in anthropics/financial-services names five kinds of problems for Claude to audit: broken formulas, balance sheet imbalances, hardcoded overrides, circular references and logic errors. A hardcoded override is a typed-in value sitting where a formula would be expected, and a circular reference is a formula that depends on its own result. Claude is told to run this audit by loading the `audit-xls` skill with scope **model**. The repository's README says that its agents draft analyst work product for review by a qualified professional and that you are responsible for verifying outputs.